A freelance developer on a claude.ai subscription dreads big multi-agent jobs because hitting her usage limit used to kill agents midway. Her workaround has been splitting the work into tiny batches.

Claude Code's dynamic workflows, scripts that orchestrate many subagents, handle this in recent versions. When an agent reaches the claude.ai usage limit, an eligible run pauses instead of failing that agent. The affected agents wait for the reset and no new ones start. Shortly after the reset, the waiting agents run again and the run proceeds without her help.

She needs Claude Code v2.1.271 or later, or v2.1.319 or later in the Desktop Code tab; earlier versions fail the affected agents. Eligibility also depends on the session type, `autoContinueAtUsageLimit` being on, a reset within 24 hours, and no more than two waits per run.